**Managed Agents Webhooks Compared with a Durable Event Log**

Developers who have built on event logs tend to assume that every change is recorded, kept until consumed and read in sequence. Webhooks in Claude Managed Agents, which are signed HTTPS notifications that Anthropic sends when a resource changes state, make none of these promises.

**Retention.** An event receives up to three delivery attempts for each endpoint. If the last one fails, the event is dropped. It is not parked for later delivery, and the receiver gets no indication that anything was lost.

**Sequence.** Arrival order can differ from the order in which things happened. An `environment.deleted` notification may come in ahead of `environment.archived` for the same environment, and `session.status_idled` may precede `session.outcome_evaluation_ended`. Replaying notifications as they arrive can therefore produce a wrong state. The resource fetched from the API is the basis for application state, except after a `.deleted` event, which leaves no object to fetch and is treated as final.

**Coverage.** Some changes produce no notification of any kind. Memory stores have no `memory_store.updated` type, and the omission is deliberate. Individual memories, memory versions and an environment's self-hosted work items emit nothing. Following edits to single memories means polling the memory-versions endpoints.

These limits define the role that webhooks can fill. They spare an application from holding a server-sent events stream open or polling just to react to a change. An application that needs to observe every transition of a resource has to add a reconciliation step that lists or fetches the resource and repairs whatever the notifications missed.